An agent for a mobile game studio starts one script to compile and another to run a linter. The linter's command doesn't begin until the compile finishes, although the scripts are unrelated.

The session uses async tools in Claude Managed Agents (beta) in a cloud environment, where all the scripts of a thread share the thread's shell. The server can delay a `bash` call until the thread's running `bash` call ends, even when a different script made that call. A call that waits for the developer's confirmation is different: it doesn't hold the shell, so later calls can run first. A deploy command awaiting approval can be overtaken by commands issued after it.

In a self-hosted sandbox, several `bash` calls can be open at the same time, and the worker determines which shell runs each one.